Three needs call for three remedies when Claude Code's auto mode classifier judges a call unsafe. A single intended action needs only your next message stating the intent, followed by a retry. A command wanted from then on needs an `allow` rule. A destination used across the task, for example a repository host, an internal domain, or a package registry, belongs in the `autoMode.environment` setting. These remedies fit a `Blocked by auto mode` line, not text that reports a problem with the classifier itself.